Deepa writes TypeScript in VS Code and listens to her editor through VoiceOver. She has installed the Claude Code extension and chats with Claude in its panel rather than in a terminal. Before starting, she hunts for a switch to make that panel readable aloud and can't decide which one applies.

She doesn't need one. In VS Code, the Claude Code extension's chat panel works with a screen reader without screen reader mode, provided she is on Claude Code v2.1.236 or later. Her one task is to confirm that her version meets that minimum.

Screen reader mode is the opt-in feature that replaces Claude Code's visual terminal interface with plain, linear text. It matters if Deepa runs `claude` in a terminal instead. Adding `"axScreenReader": true` to her user settings file applies in any terminal, including the VS Code integrated terminal.